`BetaAnalyticsLinesOfCode` is an object in the beta organization Analytics API of the Claude platform that reports lines of code added and removed via Claude Code. It has two fields, and both are numbers: `added_count` gives the lines of code added, while `removed_count` gives the lines of code removed.

```
BetaAnalyticsLinesOfCode object
  added_count: number
  removed_count: number
```